**Specification exercise: a double-size Claude button for a desktop app**

*Task.* A desktop app without HTML needs a "Sign in with Claude" button whose text is 28 pixels. Work out its dimensions and decide where the logo comes from. The button serves Claude Platform OAuth, a Beta Service that can change and might not be suitable for production use.

*Starting values.* The web button's default sizes hold at 14-pixel text on a page with a 16-pixel root font size. A button built without HTML takes the same colors and sizes and scales them together in the same way: everything follows the font size except the border and the focus outline. Going from 14 to 28 pixels is a factor of 2.

| Part | Default | At 28-pixel text |
| --- | --- | --- |
| Height | 40 pixels | 80 pixels |
| Padding above and below | 8 pixels | 16 pixels |
| Padding at the sides | 12 pixels | 24 pixels |
| Corner radius | 8 pixels | 16 pixels |
| Logo | 20 by 20 pixels | 40 by 40 pixels |
| Gap from logo to words | 10 pixels | 20 pixels |
| Border | 1 pixel | 1 pixel |
| Focus outline | 2 pixels | 2 pixels |

The text keeps weight 500 and the system's sans-serif font.

*Logo.* On the web, the `<a class="claude-button">` element contains the logo as inline SVG, which is why it needs no Anthropic host in a Content Security Policy. The desktop app uses the file `claude-logo.svg` (viewBox `0 0 24 24`, fill `#D97757`).

*Screen readers.* The web markup sets `aria-hidden="true"` on the SVG because the button's words already name the logo. The desktop button must hide its logo from screen readers for the same reason.